Three birthdays fall in the same month for Priya, a school librarian, and she has a different amount to spend on each person. She already uses Claude for everyday planning and wonders whether it can help with shopping for tech presents too.

One option is Gadget Flow, a plugin listed in the Claude marketplace on claude.com. Its page has an "Add to Claude" button. According to its listing, the plugin finds gadgets and gifts for anyone on any budget, which matches her mix of recipients and spending limits. The listing also says it filters by category, brand or use case, compares top picks side by side, shares them, and reads the latest from the Gadget Flow blog. Priya can add the plugin from claude.com/marketplace/plugins/gadget-flow and then ask Claude about each gift.